**Q: A manual transaction showed up in our TRES Finance ledger after I created a reevaluation. I think the reevaluation made it, and that deleting the reevaluation will remove it. Am I right?**

You're right on both points. In TRES Finance, creating a reevaluation (an adjustment to the fair market value of inventory lots at a point in time) also creates a manual transaction that represents the adjustment in the ledger. Deleting the reevaluation with `deleteReevaluation` removes that manual transaction too. The tres-cost-basis skill in the TRES Finance plugin for Claude Code tells Claude to always confirm with the user before creating a reevaluation and to inform them of this side effect.

```graphql
mutation DeleteReevaluation($reevaluationId: Int!) {
  deleteReevaluation(reevaluationId: $reevaluationId) {
    status
  }
}
```